**How to sign in with the `ant` CLI for organization webhooks**

The organization webhooks endpoints of Claude Platform accept an access token with the `org:admin` scope, the short-lived credential that manages a whole Claude Console organization. They add one condition: the token must be scoped either to the default workspace or to no workspace at all. The steps below produce a token with no workspace scope.

You need the admin role and the latest version of the `ant` CLI. Work in a shell that you keep for administration, because the commands change environment variables.

```bash
unset ANTHROPIC_API_KEY

ant auth login --profile webhooks --scope "org:admin"
export ANTHROPIC_AUTH_TOKEN=$(ant auth print-credentials \
  --profile webhooks --access-token)
```

Two things differ from the ordinary admin sign-in, `ant auth login --profile admin --admin`. The login command passes `--scope "org:admin"` where the ordinary one passes `--admin`. The profile also gets its own name, here `webhooks`, and that name has to appear in both `ant auth login` and `ant auth print-credentials`.

The first line matters because the SDK and the CLI use the key and ignore the token while `ANTHROPIC_API_KEY` is set.

Expect the new profile to be narrow. It holds `org:admin` and nothing else, so it can't call Claude, and your usual commands won't run under it.

When you build an HTTP request yourself, put the token in the `Authorization` header with the word `Bearer` in front:

```
Authorization: Bearer <credential>
```